Running code on GPUs or CPUs, deploying an app and later updating it, starting a Sandbox, building an image, and moving files in or out of a Volume are all tasks that Claude can perform in a Modal workspace. What makes these tasks possible is the Modal connector, which the Claude marketplace on claude.com offers for working with a user's Modal workspace directly.